A permission prompt is easier to answer when it carries more detail about the request. Version 0.1.74 of the Claude Agent SDK for Python gave `can_use_tool` callbacks more material for such prompts by enriching the context they work with. The additions were `title`, `display_name`, `description`, `decision_reason` and `blocked_path`, and all five are fields of `ToolPermissionContext`.

```python
def summarize(context: ToolPermissionContext) -> str:
    return f"{context.display_name}: {context.blocked_path}"
```